**The Confluence error "A page with this title already exists"**

A `400` response carrying the message "A page with this title already exists" comes from the Confluence Cloud REST API when a new page is given a title that another page in the same space already has. The scope of the check is the space. Anthropic's confluence-api skill, part of the claude-tag-plugins repository, sums up the rule behind the error as "Titles are unique per space."